Receiving an event, finishing the task, and saving a record of what happened are the steps an always-on agent takes each time it wakes, before returning to sleep. Anthropic's November 13, 2026 guide "Building always-on agents" calls this period of work a run. The transcript of messages and tool calls that the work takes place inside has a separate name, the session. The two terms are distinct: the first is a stretch of activity, and the second is the transcript that holds it.